**Self-test: predict what `/claude-api latency-optimize` does**

The `/claude-api latency-optimize` subcommand works on shortening the time per completed task in an application that calls the Claude API. Predict the outcome of each case, then read the answer.

**1. You type the subcommand alone in a repository containing an agent loop.**
It opens with no questions. It reads the calling code and any timing logs, locates where the time goes, and returns two or three changes that fit, with their risks and what measuring them would take. Files stay unedited. It closes by stating that timing spends real API money, giving the expected cost and asking for approval.

**2. You type it alone where no code calls the Claude API.**
It says so and asks which code you mean.

**3. You add "make it faster".**
That request is permission to edit, so the changes are made. The exception is any change that costs money, which is proposed with its price until you choose a cost limit covering it.

**4. You add "find what you can, I'm out for two hours, keep it under fifty dollars", and the project has an eval.**
It proceeds unattended. Fifty dollars is consent to spend up to that figure, two hours bounds the work, and assumptions are recorded in the report. It states which credential variable and base URL the runs use. The eval allows a measured search sized to the money, and a small budget produces only directions with rough sizes.

**5. The same request, but the project has no eval.**
The budget is spent timing the changes most likely to matter and on the cheapest quality check available. Every result reads "quality not checked", and the report gives directions and claims no wins.